**Sending MCP requests with no discovery step**

A client can send its first real request straight away, receive an error if its protocol version is not accepted, and try again with a mutually supported version. That flow describes two Model Context Protocol (MCP) peers that both convey version, identity and capabilities in per-request `_meta`, as revision `2026-07-28` and later do. The mismatch error is named `UnsupportedProtocolVersionError`, and the optional discovery call is `server/discover`. MCP calls such implementations "modern", and the modern-client, modern-server pairing works.